**Q: Do I have to parse `sub` to get our org ID out of a Claude Tag token?**

A: No. Every Claude Tag identity token carries your organization ID in its own `tenant` claim. It is the same value that appears between `/org/` and `/agent/` in the subject prefix, which is the start of every token's `sub` claim:

```text
wimse://identity.anthropic.com/org/<your organization ID>/agent/
```

To see the value your authorization server should expect, click **Connect an authorization server** in the **Authorization servers** section of the **Federated agent access** page. The **Set your authorization server to accept these values** card has a **Tenant ID for tokens** row showing your organization ID.